A `chan_` ID can stand for the same project as a `claude_proj_` ID once that project has been upgraded. Reports from Claude Platform's Usage and Cost Analytics API (beta header `analytics-usage-cost-2026-08-24`) may list the project under both, so it appears in more than one row with different IDs. The name for the `chan_` ID comes from Get Project Usage. Get Chat Project Usage is the wrong call for it.